**Will a Python header swap survive retries and async?**

*I need the key in `X-Api-Key` for a legacy gateway, in both sync and async code, and it mustn't vanish when a call is retried. What's the hook?*

Give the HTTP client an `auth` function. The Anthropic Python SDK 2.0.0 (Claude API version `2026-10-21`) sends the key as a bearer token, and this function moves it back on every request the client sends, retries included:

```python
import httpx2
from anthropic import Anthropic, DefaultHttpxClient


def send_x_api_key(request: httpx2.Request) -> httpx2.Request:
    if request.headers.get("Authorization") == f"Bearer {api_key}":
        del request.headers["Authorization"]
        request.headers["X-Api-Key"] = api_key
    return request


client = Anthropic(api_key=api_key, http_client=DefaultHttpxClient(auth=send_x_api_key))
```

No second version is needed for async code. Pass the identical function to `AsyncAnthropic` as `http_client=DefaultAsyncHttpxClient(auth=send_x_api_key)`.